**Q: Could someone show a whole C# request that has Claude's API clear out tool uses from the context? I'm lost on the beta string.**

That feature is context editing, which is beta in the Claude API C# SDK. Import `Anthropic.Models.Beta.Messages`, call the beta client path, and pair the edit with the flag `context-management-2025-06-27`:

```csharp
var response = await client.Beta.Messages.Create(new MessageCreateParams
{
    Model = "claude-opus-5-6",
    MaxTokens = 4096,
    Betas = ["context-management-2025-06-27"],
    ContextManagement = new BetaContextManagementConfig
    {
        Edits = [new BetaClearToolUses20250919Edit { Keep = new BetaToolUsesKeep(3) }]
    },
    Messages = [ new BetaUserMessageParam { Content = "..." } ],
});
```

The edit object goes in the `Edits` list of `BetaContextManagementConfig`. A similar-looking flag, `compact-2026-01-12`, is the wrong choice for this request, since it belongs to a different edit type, `BetaCompact20260112Edit`.